**I already match on `kind()` for broad categories of Claude API errors in Rust, but I want to react to one precise failure, an enforced spend limit being reached. How do I get that specific?**

Check the API error's code. In the Claude API Rust SDK, the error inside `CallError::Api` has an `error_code()` method. It returns an `Option`, so compare it with `Some(&...)` around a value from `anthropic::error::ErrorCode`. As an arm in your match on the call's result:

```rust
Err(CallError::Api(error))
    if error.error_code() == Some(&anthropic::error::ErrorCode::EnforcedSpendLimitReached) =>
{
    eprintln!("Spend limit reached: {error}");
}
```

`CallError` is imported from `anthropic`. Rust tries match arms in order, so put this arm above any broader `CallError::Api` arm that could catch the same error. Like `kind()`, the code lets you branch without reading the message text.